The founder of a mid-sized company has heard that a competitor was bought outright, and she wonders whether deals like that say something about her own firm's worth. The method that uses such deals is precedent transactions analysis. The valuation reference of the initiating-coverage skill, in the equity-research plugin of Anthropic's anthropics/financial-services repository, describes it as valuing a company by the prices paid for similar companies in M&A (merger and acquisition) transactions. Because it looks at what acquirers paid, it reflects control premiums, the amount offered above the target's unaffected stock price, and strategic value. Trading comparables, by contrast, draw on public market valuations. The reference treats these two methods and discounted cash flow analysis as the three primary valuation methodologies in equity research.